The Claude API account sign-in is the Claude Desktop option (the **Use your Claude API account** screen) that lets a user sign in with Claude Console or enter an API key with no administrator setup. Claude Desktop neither offers nor accepts it on a device where an MDM profile, a registry policy, or the root-owned configuration file on Linux manages the configuration. A profile takes effect at the app's next launch. Until then, a running app can still offer and accept the sign-in.